**Q: Who actually has work to do because of the prefix check in Claude Fable 5.2? Trying to work out which of our teams to notify.**

A: Sort them by what builds their requests. The prefix check verifies that nothing before a thinking block has changed, and Claude Fable 5.2 and Claude Mythos 5.2 return a 400 error when it fails. Teams whose requests come from Claude Code, claude.ai, Claude Managed Agents, or the Claude Agent SDK have nothing to change. The ones to notify write their own requests and alter the system prompt, the tools, or the message history during a conversation. They should test before switching. For code on Claude Fable 5.1, the migration guide has a prefix check section. For code on Claude Mythos 5.1, it covers migrating to Claude Mythos 5.2.